**Tool restriction as the lock for read-only memories**

Restricting the agent's tools is the method for keeping the local copy of a `read_only` memory store unchanged in a Claude Managed Agents self-hosted sandbox (beta). It takes two steps. Disable the `bash` tool for that agent, and give it no custom tools or MCP servers that write to the sandbox's filesystem. `write` and `edit` already refuse changes in that directory. Mounting a read-only volume at the store's path is not an alternative, as it causes the worker to fail the work item.